A ticketing platform lets two staff dashboards approve an agent's seat changes. The developer acts on the first approval event that appears, but appearing doesn't mean that it took effect.

In Claude Managed Agents (beta), a `user.tool_confirmation` event without `processed_at` is only queued, and the server can still drop it. The TypeScript reference custom tool loop (SDK 1.19.0 or later) ignores those and treats the first processed confirmation for a `tool_use_id` as the decision:

```typescript
if (!("id" in event) || seen.has(event.id)) return;
if (event.processed_at) {
  seen.add(event.id);
} else if (event.type === "user.tool_confirmation") {
  return;
}
if (event.type === "user.tool_confirmation" && !states.has(event.tool_use_id)) {
  states.set(event.tool_use_id, event.result);
}
```

`seen` is a set of event IDs, and `states` maps call IDs to their state. Duplicates are filtered by `id`, but an event joins `seen` only once it has `processed_at`, so a later processed copy is still handled.